**Welcome note for a new teammate: finding your way around Claude Managed Agents in the Java SDK**

Hi Noor,

Two resources matter in our Claude Managed Agents code, and both hang off the SDK's beta namespace. An *agent* is the stored, versioned configuration, reached through `client.beta().agents()`. A *session* is a run started from an agent, reached through `client.beta().sessions()`.

The package names follow that split, which helps when your IDE cannot resolve a class. For updating an agent, import `AgentUpdateParams` from `com.anthropic.models.beta.agents`. For messaging a session, take both `EventSendParams` and `BetaManagedAgentsUserMessageEventParams` from `com.anthropic.models.beta.sessions.events`.

On your first day you will probably want to see how often our agent has been revised. That question concerns the agent, so the call takes `agent.id()`. This loop walks all versions with `autoPager()` and prints each version with the time it was updated:

```java
for (var version : client.beta().agents().versions().list(agent.id()).autoPager()) {
    System.out.println("Version " + version.version() + ": " + version.updatedAt());
}
```

Giving an instruction works differently. People say they are "talking to the agent", yet in code the user message goes to a session, and `send` expects `session.id()` in first position:

```java
client.beta().sessions().events().send(session.id(), EventSendParams.builder()
    .addEvent(BetaManagedAgentsUserMessageEventParams.builder()
        .addTextContent("Summarize the repo README")
        .build())
    .build());
```

Before you run that send, open the session's event stream with `client.beta().sessions().events().streamStreaming(session.id())`. Events from before the opening do not arrive on it.